A junior analyst at a small research boutique has finished projecting a retailer's financials and now has to work out what the company is worth. In Anthropic's financial-services GitHub repository, the equity-research plugin's initiating-coverage skill handles this in Task 3, Valuation Analysis. It values the company three ways: a discounted cash flow (DCF) analysis, comparable companies, and precedent transactions, meaning past deals, which are used only if applicable. The skill runs one task per request, so she asks for it directly, in a form like "Run Task 3 for Tesla using the initiating-coverage skill". The skill has Claude verify that the Task 2 financial model is accessible, load the detailed instructions from `references/task3-valuation.md`, run the valuation workflow and deliver the analysis.